Blank calendar entries, with no title and no time, occasionally show up in a meeting-scheduling assistant. Its Java code streams Claude's reply, takes the tool call from the finished message and runs the create-event function right away.

The likely cause is how `MessageAccumulator`, the Anthropic Java SDK helper that builds a final message from streaming events, treats bad tool input. Input that was cut off, or that isn't valid JSON, comes back as `{}`. The function then runs with an empty object.

```java
Message message = accumulator.message();
var stopReason = message.stopReason();
```

Two checks belong before any tool runs. First, `stopReason()` reports why the response ended, which matters when the output was cut off partway through a call. Second, the input itself needs inspecting, since invalid JSON also produces `{}`. The scheduler should create an event only when the title and time it requires are present.